A platform engineer at a logistics company has moved her build pipelines to a new identity provider. The old provider is still registered as trusted in her organization's Claude API setup, and she wants to retire that entry. In the Claude API, such an entry is a federation issuer: an external OIDC identity provider registered for workload identity federation (WIF). The beta Archive Federation Issuer endpoint retires it:

```
POST /v1/organizations/federation_issuers/{federation_issuer_id}/archive
```

She puts the old issuer's ID in the path and authenticates with an OAuth access token that has the `org:admin` scope, since Admin API keys are not accepted. The call is rejected with HTTP 400 while any non-archived federation rule still references the issuer, so she deals with those rules before sending it.